# Code review: client setup for auto-resume (Anthropic Python SDK)

The change adds `BetaAutoResumeMiddleware`, which continues turns that stop early. `TimingWrapper` is the team's own middleware, and `refusal_fallback` is a `BetaRefusalFallbackMiddleware` instance.

```py
client = Anthropic(middleware=[
    TimingWrapper(BetaAutoResumeMiddleware(max_resumes=3)),
    refusal_fallback,
])
```

**1. Unwrap it.** When `BetaAutoResumeMiddleware` sits inside another middleware, message threads do not resume and tool runners ignore its limits. Register it directly in `middleware` or `with_middleware()`.

**2. Remove `refusal_fallback`.** `BetaRefusalFallbackMiddleware` and `BetaAutoResumeMiddleware` cannot be used together. Handle refusals with the `fallbacks` request param where that param is available, and keep in mind that fallbacks are not tried once a turn has resumed.

```py
from anthropic import Anthropic, BetaAutoResumeMiddleware

client = Anthropic(middleware=[BetaAutoResumeMiddleware(max_resumes=3)])
```

**3. Fix the streaming display after moving to `fallbacks`.** Under auto-resume a fallback model restarts the text and does not carry on from it, so words shown before a `fallback` block can appear again after it. Our view reads `text_stream`, which leaves that block out. Iterate over the stream's events, and when the `fallback` block arrives, clear the reply's displayed text since the last tool result. Send the history back unchanged.

**4. Handle the exceptions per call.** The description says one endpoint needs different limits and another needs no resuming. For the first, add a second `BetaAutoResumeMiddleware` through `client.with_middleware()`, since the one added last applies. For the second, pass `resumption={"type": "disabled"}` on that call.